**Which limit do the rate-limit headers on Compliance API Security posture responses refer to? The numbers don't always match what other endpoints show.**

Two limits apply to Security posture: the shared Compliance API limit (600 requests per minute per parent organization) and the endpoint's own lower one. The `anthropic-ratelimit-requests-*` headers report only one of them on a given response.

When a request is refused, the headers describe whichever limit refused it. Otherwise they describe the limit with fewer requests left. So `anthropic-ratelimit-requests-limit`, `anthropic-ratelimit-requests-remaining` and `anthropic-ratelimit-requests-reset` from this endpoint may reflect either budget, and your client shouldn't assume they always give the state of the shared one.